The `claude-desktop` package installs the Claude desktop app on Linux (beta) once Anthropic's apt repository is registered. Package lists are refreshed first, then the app is installed:

```bash
sudo apt update
sudo apt install claude-desktop
```

If `apt update` can't reach or verify a repository added for some other app, the install can go ahead. An error that names `downloads.claude.ai` is different: the signing key and repository setup must be started again from the beginning.